An online language school is about to offer stricter data handling to the companies that buy seats for their staff. Its app, built on Claude Platform, has a one-tap lesson digest and a free conversation partner, and the team doesn't know which rules cover which.

Classification comes first. Before serving its own customers ("end customers") with Enterprise Frontier Safeguards (EFS) or, on certain models, zero data retention (ZDR), the builder labels each offering separately as promptable or non-promptable. That label determines the requirements the offering must meet.

Two questions settle it: can end customers tell Claude what to do in their own words, and can they get back whatever they ask for? Yes to both means promptable. An enforced "no" to either means non-promptable. When unsure, the school contacts its Anthropic account team before going live and treats the offering as promptable until it has an answer.